**We've been packing a lot of data into `requestState` between calls. Does that count toward any size cap when Claude chat gets our elicitation result?**

Yes, `requestState` is counted. Elicitation is the Model Context Protocol (MCP) mechanism that lets a remote server ask the person for input during a tool call, using an `input_required` result on specification version 2026-07-28. In a Claude chat conversation, keep one such result under 32 KiB, measured with its `requestState` included.

An oversized result can go wrong in two ways: Claude can cancel the request without showing it, or the tool call can fail. If your requests get cancelled unseen, measure the whole result as one thing to check, and shrink `requestState` when it pushes the total to 32 KiB or more.